**Q: My understanding is that the host kicks off the shared session in a Zoom App, and can share the app's screen in the same call. Have I got that right?**

Yes. In the Collaborate mode guide of the Zoom plugin for Claude, from Anthropic's `knowledge-work-plugins` repository, the host starts Collaborate mode (real-time app state shared across participants) with `startCollaborate()`. Passing `shareScreen: true` also shares the app screen. The app then follows collaborate state changes through the `onCollaborateChange` event:

```javascript
// Host starts collaborate mode
await zoomSdk.startCollaborate({
  shareScreen: true  // Also share the app screen
});

zoomSdk.addEventListener('onCollaborateChange', (event) => {
  console.log('Collaborate state changed:', event);
});
```

In the guide, `zoomSdk` is imported from `@zoom/appssdk`, and both `startCollaborate` and `onCollaborateChange` are listed as capabilities in an earlier `zoomSdk.config()` call.